**Animation and pointer input in a Claude Code mod**

For an animated area, or one that responds to the pointer, a mod hands a region over to a separate file of its own. That file cannot call the mods API, so it communicates by posting data, and the mod's hooks see each post as a `ui.message` event. Failures while loading, drawing, or running show up as `ui.fault` (Claude Code v2.1.289 or later). The element that creates such a region is `Client`, available in the terminal and on Desktop.